SEP-2567, the Model Context Protocol (MCP) proposal created on 2026-03-11 to remove sessions, tests session scoping against a shopping example. An orchestrator spawns several subagents to research products. They should all add to one cart, since they are building one order, yet each needs separate browser state for browsing different sites in parallel. Sharing the parent's session gives them the shared cart, but they clobber each other's browser state. Giving each subagent its own session isolates the browsers and wrongly isolates the cart as well. Neither session boundary meets both needs.